A policy owner hears that an AI tool has been asked to fix a gap in the document she maintains. She pictures her approved text overwritten, restyled from top to bottom and ticked off as done before she has read it.

The `/policy-redraft` skill in the regulatory-legal plugin of Anthropic's claude-for-legal repository lists all three as things it does not do. Applying the redraft to the source policy is the policy owner's action. The gap stays open in the tracker, because gaps close when the redraft is applied and approved. The whole policy isn't rewritten either, since the skill aims for the smallest possible edit that closes the gap, striking a word before a sentence and a sentence before a paragraph. What she receives is a proposal in a separate file.